# Which workspace does a nightly Rust job run in?

A publishing house runs an overnight Rust job that asks Claude to write catalog blurbs. The job is moving to a service account API key that is scoped to the whole organization, and the developer notices that nothing in the code says which workspace the requests are for.

On the Claude API, that information travels in a request header. With a personal or service account key scoped to the organization, set the workspace ID in `anthropic-workspace-id`:

```
anthropic-workspace-id: <workspace ID>
```

The instruction applies to both kinds of key, personal and service account, when the key's scope is the organization. The Anthropic Rust SDK, which is in beta, offers a per-request option for selecting the workspace; it is described under "Select a workspace" on the Developer API keys page.